**Design Note: Status and Data Handling of Context Editing on Claude Platform**

*Scope.* This note records the release status and data handling properties of context editing, the Claude feature that removes selected content, such as old tool results or earlier thinking blocks, from conversation history.

*Request surface.* The statements on data handling cover Messages API calls to `/v1/messages` that carry `context_management`.

*Release status.* No model offers context editing outside beta. Requests need the `context-management-2025-06-27` beta header.

*Data handling.* Two statuses apply, and they differ:

| Program | Status for context editing |
| --- | --- |
| Zero data retention | Eligible; restrictions apply to Covered Models |
| HIPAA | Not eligible |

The zero data retention entry comes with an operational detail: context edits, meaning tool use clearing and thinking clearing, are applied in real time. The Covered Models restriction is part of the status and should travel with it whenever the eligibility is quoted.

Zero data retention eligibility should not be read as HIPAA eligibility. Context editing has the first and lacks the second.

*Related cost consideration.* Prompt caching is a separate feature that caches prompt prefixes to cut latency and cost. Because context editing interacts with the prompt cache, designs that use both features should treat caching as part of the context editing decision.